**`BetaManagedAgentsMCPProbe` and `BetaManagedAgentsRefreshHTTPResponse`**

`BetaManagedAgentsMCPProbe` and `BetaManagedAgentsRefreshHTTPResponse` are two object types used in Managed Agents vault credential validation in the beta Claude API. A probe is the check run when a credential is validated. `BetaManagedAgentsMCPProbe` describes the failing step of an MCP validation probe. `BetaManagedAgentsRefreshHTTPResponse` is an HTTP response captured during a credential validation probe.